A design agency keeps its Claude plugins in a Git repository. A developer writes a check that compares each `plugin.json` with what the organization's inventory reports, and the check flags mismatched titles and versions on plugins that are working fine.

The mismatches can be legitimate. A plugin declares `name`, `displayName`, `description`, and `version` in its manifest. The Plugins API for Claude Enterprise organizations reports the last three as `display_name`, `description`, and `manifest_version` for the served version, and each is `null` when none is declared.

A plugin synchronized from Git also has an entry in `marketplace.json`, the file that lists the marketplace's plugins. That entry sets the plugin's `name` and can set the other three values too. The API's fields can therefore differ from the plugin's own `plugin.json`. For Git-synchronized plugins, the check needs to take the `marketplace.json` entry into account.